**Q: Could someone paste a curl command for listing the collaborators on a Claude project? I just want to try it from my terminal before writing any code.**

This calls the Claude Compliance API's List project collaborators endpoint:

```bash
curl https://api.anthropic.com/v1/compliance/apps/projects/$PROJECT_ID/collaborators \
    -H 'anthropic-version: 2026-10-21' \
    -H "Authorization: Bearer $ANTHROPIC_COMPLIANCE_API_KEY"
```

Set two environment variables first. `PROJECT_ID` holds the project ID as the list endpoint returns it, for example `claude_proj_abc123`, and `ANTHROPIC_COMPLIANCE_API_KEY` holds the key sent as the bearer token. The request is a GET with no body. Since the command sets no `limit`, it returns at most 20 entries, the default, each one an active role assignment on the project.